**Blameless review (practice exercise): the Claude API retry that had no plan B**

*The scenario below is fictional and written for training.*

**What happened.** A travel planning assistant built on the Claude API relied on server tools, meaning tools that run on the server. After a refusal, the assistant fell back to another model with a fallback credit retry, which is a retry that carries a credit token. One afternoon the API rejected the token, and the traveler saw an error instead of an itinerary.

**The wrong assumption.** The team had written the retry as though the token would always be accepted. The Claude API may reject a credit token, so any application that sends one needs a recovery path.

**The fix we turned down.** One engineer proposed restarting the whole turn after any rejection. The reviewers asked whether server tools that had already run would run again, and nobody could rule it out.

**The fix we adopted.** We followed Claude Platform's example "Recovering from a rejected fallback credit retry", which has two properties:

1. After a rejection, it tries progressively simpler retries, stepping down from one to the next.
2. Throughout those steps, it takes care that server tools do not run twice.

**Follow-up.** Each refusals and fallback example on Claude Platform shows a sample next to its result, so we compared our behavior with the result shown. We also assigned owners to read the three sibling examples: retrying on another model from client code, streaming with server-side fallback, and retrying refused batch requests.